Claude Mythos Preview always thinks, and the Claude API offers no way to turn thinking off on this model. A request that sends the thinking type `"disabled"` gets a 400 error. To reduce how much Claude Mythos Preview thinks, leave out the `thinking` parameter and lower the effort level, which is set through `output_config.effort`.